`toolrunner.NewBetaToolFromJSONSchema` opens the sequence for the Claude Go SDK's beta tool runner by returning a tool and an error to check. The tool then goes into a `[]anthropic.BetaTool` for `NewToolRunner`, and `RunToCompletion(ctx)` yields the final message. Below, `handler` is the tool's function and `messages` is the starting conversation.

```go
searchDocuments, err := toolrunner.NewBetaToolFromJSONSchema(
	"search_documents", "Search documents for relevant information.", handler)
if err != nil {
	log.Fatal(err)
}

runner := client.Beta.Messages.NewToolRunner(
	[]anthropic.BetaTool{searchDocuments},
	anthropic.BetaToolRunnerParams{
		BetaMessageNewParams: anthropic.BetaMessageNewParams{
			Model:     anthropic.ModelClaudeOpus5_6,
			MaxTokens: 1024,
			Messages:  messages,
		},
	},
)

finalMessage, err := runner.RunToCompletion(ctx)
```